Four kinds of request about TestDino releases are offered as a good fit for one skill: getting a list of a project's releases, seeing the details of a particular release such as MS-12, setting up a sprint or iteration release, and changing a release's dates or status. Together they match the four actions the skill exists for, which are browsing, inspecting, creating and updating. The skill that gives these examples is `testdino-releases`, from the TestDino plugin.